LatchBio's listing in the Claude marketplace describes the Latch MCP, which connects Latch to Claude, as a way to run bioinformatics pipelines. In the listing's words, users can "Run serverless bioinformatics pipelines written in Nextflow or Python without leaving Claude." Two languages are named for writing the pipelines, Nextflow and Python, and the pipelines are described as serverless.